**Format of a Claude Code subagent definition**

A subagent definition in Claude Code, as Anthropic's examples show it, is Markdown that opens with YAML frontmatter between `---` lines. The frontmatter holds `name`, `description`, a comma-separated `tools` list and, in some examples, `model`. A body of instructions follows. The example descriptions carry cues about when to delegate, such as "Use immediately after writing or modifying code." This is the opening of the code reviewer example:

```markdown
---
name: code-reviewer
description: Expert code review specialist. Proactively reviews code for quality, security, and maintainability. Use immediately after writing or modifying code.
tools: Read, Grep, Glob, Bash
model: inherit
---

You are a senior code reviewer ensuring high standards of code quality and security.
```